Problem reporting in the Model Context Protocol (MCP) project follows three routes, chosen by the kind of problem. A vulnerability is reported in private. A bug, a typo or unclear wording in the MCP specification or docs becomes an issue in the specification repository, github.com/modelcontextprotocol/modelcontextprotocol. A problem with an MCP SDK or tool is also filed as an issue, but in the repository that belongs to that particular SDK or tool.